**Token fields in a Managed Agents usage snapshot**

`input_tokens`, `output_tokens`, `cache_read_input_tokens` and `cache_creation` are the optional token fields of `BetaManagedAgentsSessionUsageSnapshot` in the beta Claude Managed Agents API. The first two total the input tokens consumed and the output tokens generated across all turns. `cache_read_input_tokens` totals the tokens read from prompt cache. `cache_creation` reports tokens used to create prompt cache entries, broken down by cache TTL (time to live).

```
input_tokens: optional number
output_tokens: optional number
cache_read_input_tokens: optional number
cache_creation: optional BetaManagedAgentsCacheCreationUsage
```